**Could someone sketch the overall shape of streaming a Claude Managed Agents session in Java? I have a `session` object and no idea what comes next.**

There are three steps. Open the server-sent events (SSE) stream with `streamStreaming(session.id())` in a try-with-resources statement, send your user message from inside that block, and then walk the events with a for-each loop:

```java
try (var stream = client.beta().sessions().events().streamStreaming(session.id())) {
    client.beta().sessions().events().send(session.id(), EventSendParams.builder()
        .addEvent(BetaManagedAgentsUserMessageEventParams.builder()
            .addTextContent("Explain the build setup")
            .build())
        .build());

    for (var event : stream) {
        // handle messages, tool calls, idle status and errors here
        if (event.isSessionStatusTerminated()) break;
    }
}
```

Check your dependency first, because `for (var event : stream)` requires Java SDK 3.3.0 or later. A full loop also breaks on an idle event whose stop reason is not `requires_action`.